A teammate's new commit makes the team's review plugin rely on a second plugin that Diego has never installed. Diego is about to hunt for the missing piece and add it by hand before continuing his Claude Code session.

He can run `/reload-plugins` first. When a reloaded plugin lacks a dependency that Claude Code is able to resolve, Claude Code installs that dependency itself. If the reload applies, the summary line names what was added, in this form:

```text
(+ N dependencies: <names>) resolved
```

Two outcomes need a second step. Claude Code may decline to apply the reload, which happens when adding or removing a plugin MCP server or the `LSP` tool would invalidate the prompt cache. The summary may also show `installed but not applied`. In either case, Diego runs:

```text
/reload-plugins --force
```